`auto_stop` controls whether the Claude Managed Agents mid-level work poller posts a stop signal after its iterator exits. It applies to self-hosted environments, where your worker claims items from Anthropic's work queue. Set it to `False` when the container launched for a session is the one responsible for the stop call. The Python SDK spells it `auto_stop`, TypeScript `autoStop`, and Go `AutoStop`.

```python
client.beta.environments.work.poller(
    environment_id=environment_id,
    environment_key=environment_key,
    auto_stop=False,  # the launched container owns the stop call
)
```